**A few of my colleagues don't write code. Could they still try agents on our self-hosted Claude Managed Agents server without installing anything?**

Yes, through the server's console. The console is a webpage that a self-hosted Claude Managed Agents server serves at the same address as its API, so if your applications call `https://cma.example.com`, the console is at that address too.

In the browser, people create agents and run sessions. The console is also where environments, credential vaults, memory stores, and skills are managed. None of this needs an SDK or a CLI. An administrator has to set up sign-in first, and each person's role determines what the console shows them.